Every September a university admissions office takes on seasonal staff, and Dmitri, the office manager, has to invite them to the team's Retool workspace. He also has to check who is already a member and withdraw invitations sent by mistake.

The Retool plugin for Claude has separate tools for users and for user invites. Two concern users: `retool_list_users` and `retool_get_user`. Six concern invites:

```
retool_create_user_invite
retool_list_user_invites
retool_get_user_invite
retool_delete_user_invite
retool_set_user_invite_attribute
retool_delete_user_invite_attribute
```

Judging by the names, the user tools list users and get a single one, which answers who already belongs. The invite tools create, list, get and delete invites, and they set or delete an attribute on an invite. For a mistaken invitation, the matching name is `retool_delete_user_invite`. The plugin's Claude marketplace listing puts "Manage users" first among the tasks available from Claude Chat or Code.